Role permissions for Managed Agents scheduled deployments (beta) on Claude Platform on AWS are the actions that the agent's IAM role is allowed to perform. Each run of a deployment creates its session as that role, which lives in your AWS account and is set through the agent's `execution_identity` field. The role must be allowed three actions:

- `aws-external-anthropic:CreateSession`
- `sts:GetWebIdentityToken`
- `sts:TagGetWebIdentityToken`